**Q: With several subagents working at once, can I tell who called which tool in the Multi-Agent Research System?**

You can, because the `research-agent` demo in `anthropics/claude-agent-sdk-demos` tracks all tool calls with SDK hooks. Hooks intercept every tool call before and after it executes. For each call the demo records four things:

- **Who:** the agent that made the call, such as RESEARCHER-1 or DATA-ANALYST-1.
- **What:** the tool name, such as WebSearch, Write or Bash.
- **When:** a timestamp.
- **Input and output:** the parameters and the results.

A search by the first Researcher is therefore attributed to RESEARCHER-1, even while other Researchers run in parallel. The logs go to `transcript.txt` and `tool_calls.jsonl` inside `logs/session_YYYYMMDD_HHMMSS/`.